For roadmap integration, ticket context and status tracking, Anthropic's product-management plugin relies on its project tracker category of MCP connections, meaning links from the plugin to outside tools. The plugin, part of the knowledge-work-plugins repository, includes five tools in this category. A team whose work is tracked in Asana, Atlassian, ClickUp, Linear or monday.com will find its tracker among them.